# What state is the workspace in after an error?

Provisioning scripts need to know what a failed call left behind. With the Claude Platform Admin API and customer-owned storage (your own bucket, used with the Enterprise Frontier Safeguards beta), a workspace request can fail with nothing saved, with part of it saved, or with a new workspace already in place.

| Response | State afterward | Next action |
| --- | --- | --- |
| A check refuses the bucket in `transcripts_storage` | Unchanged | Fix the cause, or resend without `transcripts_storage` |
| The request without that field returns `transcripts_storage_required` | That field can't be left out | Use a bucket able to receive Transcripts and Safety Cases, or contact your Anthropic account team |
| Some changes might have been saved and others not | Possibly partial | Read the message, then send the same request again |
| A create returns `workspace_created_incomplete` | The workspace exists | Don't resend; follow the message |

The last two rows look alike and call for opposite handling.

After a partial save, resending is the fix, because changes already saved aren't applied twice. One step may come before it: if the message asks you to set `safeguards_storage` to `none` first, do so. That field is `SafeguardsStorage` in C# and Go, and `safeguardsStorage` in Java and PHP.

After `workspace_created_incomplete`, a second create produces a second workspace. The message usually directs you to update the existing one, whose ID is in `error.details.workspace_id`. An organization with Legacy Zero Data Retention (ZDR) handles that instruction differently: it archives the workspace and creates a new one.